A developer at a used-car marketplace wants Claude to review every photo of a dealer's inventory in one go. His draft script keeps a long conversation going, attaches 40 photos in each of three user messages, and checks each file's size on disk.

Two limits apply, according to the Claude Academy course on Claude with Google Cloud's Vertex AI. A single request can hold up to 100 images, counted across all messages in the request, so three messages of 40 photos total 120 and exceed the cap. He needs to split the work over several requests. Each image can also be at most 10MB, and that size is measured after base64 encoding, the step that turns the file's bytes into text. His Python check should therefore measure the encoded string:

```python
import base64

with open("image.png", "rb") as f:
    image_bytes = base64.standard_b64encode(f.read()).decode("utf-8")

print(len(image_bytes))
```